**Q: Some task notifications in my TypeScript Agent SDK app have a `subkind` on their origin and others don't. What decides that?**

Claude Code fills in `subkind` on an origin of `kind: "task-notification"` in two cases. The first is when Anthropic servers verified where the notification came from. The second is when your own application declares the message as a scheduled run, which needs TypeScript Agent SDK v0.3.280 or later. The field is optional, so a task notification can arrive without it.

The `subkind` field requires Claude Code v2.1.213 or later. Its values include `scheduled-trigger`, `peer-send-message` and `external-event`. The `origin` object records the provenance of a user-role message, and `subkind` narrows down what raised the notification.